**Can cache diagnostics slow to a halt or error out a Claude Messages API call? Which status code do I catch?**

There is nothing to catch for it. Cache diagnostics, the Messages API feature that compares consecutive requests to explain prompt cache misses, is best-effort and never blocks or fails your request. When it has no answer, it says so inside the response's `diagnostics` field, in one of two ways. A `cache_miss_reason` with the type `unavailable` means diagnostic information was not available, and the request was processed normally. The other form means the comparison was still running when the response was serialized:

```json
{"cache_miss_reason": null}
```

That pending form can occur when the response starts very quickly. Treat it as inconclusive and look at the next turn's result.